**Claude asked for my weather tool and then nothing happened**

*First agent, so bear with me! I gave Claude a tool, the response ended with `tool_use`, and I waited. Elsewhere I've seen `pause_turn`. Am I supposed to do something?*

Yes, the next move is yours in both cases. The `stop_reason` field of a Claude API response says why generation stopped, and these two values mean the work can carry on.

With `tool_use`, Claude wants to call a tool. Execute your weather tool, then continue the conversation. With `pause_turn`, which appears in agentic flows, the model has paused and can be resumed.

Neither is the same as `end_turn`, the value for a response that Claude finished naturally. Have your loop treat `tool_use` and `pause_turn` as signals to keep going.